To show citations beside each query, a patent-scouting tool must match every web search Claude requested with what came back. Its developer has been pairing them by position, which breaks when the query and its findings land in different responses.

The Claude Messages API provides an exact link. After a server tool runs, its result block, such as `web_search_tool_result`, carries the call's `id` in `tool_use_id`. A `server_tool_use` block with `"id": "srvtoolu_01HxbWnMRmbWyMfUtJKC45rA"` therefore pairs with the result block whose `tool_use_id` holds that same string.

The split happens when Claude calls the search in parallel with a client tool, a function the app runs itself. The API defers the search until the app sends its `tool_result` message. If Claude called that server tool directly, its result block is the first item in the next response's `content`. Matching on the ID across both responses restores each pair.